A developer maintaining an eDiscovery export tool worries about missed messages and keeps stretching the lookback on her polling job, first to an hour and then to a day.

For local sessions in the Compliance API, which covers Claude Enterprise conversations run on users' machines, a more thorough option exists. The list endpoint's `updated_at` can momentarily lag true activity, but direct retrieval does not. These two endpoints always reflect the exact latest retained call:

```
GET /v1/compliance/apps/sessions/local/{session_id}
GET /v1/compliance/apps/sessions/local/{session_id}/messages
```

She can keep the regular `updated_at.gte` poll with an overlap of a few minutes and add a periodic reconciliation pass over an older window. That pass revisits the sessions in the window, retrieves them or their messages directly, and merges results by deduplicating messages on `id`. Anything the frequent poll missed during a lag can then be filled in from exact data.